**Q: Trying to get my C++ app into a meeting with the Zoom Meeting SDK on Windows, and `Join` gives back `SDKERR_INVALID_PARAMETER`. Which parameter is it unhappy about?**

That result means the join parameters are invalid, and the Zoom plugin's Meeting SDK Windows reference in Anthropic's knowledge-work-plugins repository names four things to check. Verify that the meeting number is a correct `UINT64`. Check that the meeting password is valid. Ensure that `userName`, the display name, is not empty. Also convert strings to `wchar_t*` correctly, for example by holding the text in a `std::wstring` and passing its `c_str()` pointer to the join parameters, called `params` here:

```cpp
std::wstring userName = L"Bot User";
params.userName = userName.c_str();
```